A UX designer rewriting sign-up screens and settings switches asks counsel why the wording needs comparing with the privacy policy, and whether any other documents need the same comparison.

The policy-monitor skill in Anthropic's privacy-legal plugin (repository anthropics/claude-for-legal) addresses both questions. In-product consent flows are the screens where users make data-use choices: onboarding consents, settings toggles and "we've updated our policy" dialogs. The skill says they should match the policy, because the policy says what the company does and the consent flow says what the user agreed to. It also names sector-specific notices: GLBA privacy notices, HIPAA NPPs (Notices of Privacy Practices), FERPA directory notices and COPPA direct notices. According to the skill, these have their own update obligations and their own consistency requirements with the general privacy policy. Both consent flows and such notices are surfaces that the sweep checks against the current policy.